# Six ways to isolate Claude Code

Isolation confines a Claude Code session in two respects: the files it can change and the places it can reach on the network. It matters most when Claude works with fewer permission prompts or runs with nobody watching. Six approaches exist, from a per-command sandbox up to a separate virtual machine.

**On the host, without containers.** The sandboxed Bash tool ships with Claude Code. Its boundary covers Bash, PowerShell, and Monitor tool commands together with their child processes. Setup is minimal on macOS and low on Linux and WSL2, and native Windows is not supported. Built-in file tools, MCP servers, and hooks fall outside it and keep running directly on the host. The sandbox runtime, a beta research preview, draws a wider line around the whole Claude Code process, so file tools, MCP servers, and hooks are inside it. Its setup effort is low. Neither approach needs Docker.

**In a container.** A dev container and a custom container both isolate the full development environment, and both require Docker. The dev container takes medium effort to set up, and the custom container takes medium to high effort.

**In a virtual machine.** Your own VM isolates a full operating system. It needs no Docker, but its setup effort is high. As with your own container, the entire Claude Code process lives inside the boundary, which restricts file tools, MCP servers, and hooks as well.

**In Anthropic's VM.** A cloud session by default isolates shell commands and file edits in a VM that Anthropic hosts. It involves no Docker and no setup. It does require a Claude subscription, and cloning a GitHub repository requires a connected GitHub account.